# Briefing: building the Schedule of Activities

In the clinical-trial-protocol skill from Anthropic's anthropics/healthcare GitHub repository, protocol Section 1.3 is the Schedule of Activities (SoA), a table showing which procedure happens at which visit. Claude is told to build it with 15 columns and 20 rows.

**Columns.** The first column is Procedures. After it come Screening (Day -28 to -1), Baseline/V1 (Day 1), Treatment Visits (V2-N with timing ± windows) and Follow-up Visits (± windows).

**Rows.** Ten lettered categories organize the procedures, each with its own row count.

| Category | Rows |
|---|---|
| A Administrative | 3-5 |
| B Intervention | 1-2 |
| C Concomitant Meds | 1, continuous |
| D Clinical Assessments | 5-8 |
| E Laboratory | 3-6 |
| F Imaging/Diagnostics | 2-4 |
| G Efficacy | 2-4 |
| H Safety | 2-3 |
| I PROs (patient-reported outcomes) | 1-2, if applicable |
| J Special Procedures | 0-3 |

Biospecimen collection and PK (pharmacokinetic) sampling are examples of Special Procedures.

**Cell markings.** An X means that a procedure is performed at that visit. X---X means that it is continuous, as with concomitant medications and adverse event (AE) assessment. Footnotes are written ^a^, ^b^ and ^c^.

**Visit windows.** A window is the timing allowance around a scheduled visit, and the ranges widen as the study goes on. Screening takes ≤28 days and baseline falls on Day 1. Early visits allow ±1-3 days and mid visits ±3-7 days. Late or monthly visits allow ±7-14 days, while follow-up visits allow ±14-28 days.